Code that throttles itself by reading token allowances from response headers needs a different approach on Claude in Microsoft Foundry, where Azure's monitoring tools are the way to manage rate limiting. Foundry omits the standard Anthropic headers such code depends on. The missing set covers the `-limit`, `-remaining`, and `-reset` forms of three families: `anthropic-ratelimit-tokens`, `anthropic-ratelimit-input-tokens`, and `anthropic-ratelimit-output-tokens`. A lookup for `anthropic-ratelimit-tokens-remaining`, for example, finds nothing.